**Q: Found `claude-mythos-preview` in an environment variable. I take it "preview" is the bleeding-edge build, ahead of the numbered Mythos releases?**

It's the other way around. Claude Mythos Preview came first and has been succeeded by Claude Mythos 5.2, so a request for "mythos preview" now maps to `claude-mythos-5-2`. The preview ID is deprecated, and its retirement date is still to be announced. That status covers the Claude API, Claude Platform on AWS, Claude Models on Google Cloud (Anthropic managed) and Microsoft Foundry. Amazon Bedrock and Claude Models on Google Cloud (Google managed) set their own schedules.

Before you edit the variable, check who will run the code: `claude-mythos-5-2` is limited to verified organizations. If yours isn't one, set the value to `claude-fable-5-2` (Claude Fable 5.2).